**Which agreement licenses the app in third-party mode?**

An organization that points Claude Desktop at its own chosen inference provider still uses Anthropic's application, and a license applies to that use. The same license covers the app whether or not it runs in third-party (3P) mode. The document in question is Anthropic's Commercial Terms of Service, published at https://www.anthropic.com/legal/commercial-terms.